Routing variables in a device's managed policy can be dropped by Claude Code when the same policy also carries `apiKeyHelper` or `otelHeadersHelper` and a different managed source, such as server-managed settings, wins selection. Those credential keys apply only from the selected managed source, and a source that pairs routing variables with one of them contributes the variables on the same condition. The per-key `env` merge of v2.1.223 and later therefore doesn't carry them over. The rule is known as credential-paired routing.